**Q: The corporation-versus-LLC distinction in the entity-compliance skill is only a Delaware quirk, isn't it?**

No. The entity-compliance skill in Anthropic's corporate-legal plugin applies the same entity-type discipline in every other jurisdiction whose filing regimes diverge by entity type. It offers two examples. In California, it points to the Statement of Information cadence for a corporation versus the cadence for an LLC. In Texas, it says the franchise tax applies to corporations, LLCs and LPs, but with different no-tax-due thresholds. For this reason the skill requires that when a jurisdiction's reference table is populated, it be indexed by entity type, not just by state.